`ERR_BLOCKED_BY_CLIENT` is a browser error that, according to the Team Chat preflight runbook in the Zoom plugin (anthropics/knowledge-work-plugins), usually points to interference from a browser extension, an ad blocker or a privacy filter. The runbook suggests three checks when it appears: re-test in Incognito, temporarily disable blockers for the host, and validate the request with curl first.